**Proving that the provider reviews each model's actions**

A diagnostic report with a `verdict` line and no `no_verdict` line is the passing result an administrator of Claude Desktop on Amazon Bedrock Mantle needs for every model that users can select. It shows that the provider reviews actions, which keeps Auto mode working after February 16, 2027, when Claude Code's built-in safety check ends. The report comes from the procedure "Test Auto mode checks on one device", begun at **Start a Code session in Auto mode**.